Two backlogs wait at a stock photography agency. One is 130,000 short search phrases for Claude to translate. The other is 20,000 requests that include images and add up to roughly 400 MB. The developer wants to know how to divide the work.

The Message Batches API, which processes Messages requests asynchronously, caps a single Message Batch in two ways: 100,000 Message requests or 256 MB in size. Whichever limit is reached first applies.

Each backlog runs into a different cap. The search phrases exceed the request count, so they need at least two batches even if the data is small. The image requests sit far below 100,000 but exceed 256 MB, so they also need at least two. The developer's splitter tracks both the count and the total size, and starts a new batch before either limit is passed.